An integration pinned to a 4.x Claude model may be able to accept pictures without moving to a newer one. That holds if its model ID is `claude-haiku-4-5-20251001`, `claude-sonnet-4-6`, `claude-opus-4-5-20251101`, `claude-opus-4-6`, `claude-opus-4-7` or `claude-opus-4-8`. Two of those IDs end in a date suffix, 20251001 for Haiku and 20251101 for Opus, and the other four do not. All six are supported models for Claude vision, the stable image-input feature.